**Q: So I use Claude Code through Amazon Bedrock with `sonnet`, and since updating, the to-do list has vanished and sessions open in auto mode. Did I break something?**

Both match changes in Claude Code 2.1.354. That release pointed `sonnet` and `opusplan` at Sonnet 5.6 in most Bedrock regions (previously 4.5) and on Claude Platform on AWS (previously 4.6), and the switch turns the to-do list off. This keeps it:

```
CLAUDE_CODE_ENABLE_TODO_TOOLS=1
```

Separately, terminal and VS Code sessions that were moved to Sonnet 5.6 on Bedrock start in auto mode if no mode is set. To stop that, set `disableAutoMode` to `"disable"`.